A library's renewal bot makes one request to Claude, performs the browser actions, and quits before the task is finished. It needs a repeating cycle. With the browser toolset class in Claude Platform's Python SDK (beta, also in TypeScript), the pattern without the tool runner is: request, append the assistant content, break if no toolset calls remain, run or skip calls in order, and send all results as one user message. `browser` is the toolset instance, and this loop is capped at 10 turns.

```python
MAX_TURNS = 10
for _ in range(MAX_TURNS):
    response = client.beta.messages.create(
        model="claude-opus-5-6", max_tokens=1024, tools=[browser], messages=messages
    )
    messages.append({"role": "assistant", "content": response.content})
    calls = [b for b in response.content
             if b.type == "tool_use" and b.toolset_name == browser.toolset_name]
    if not calls:
        break
    results, failed = [], False
    for call in calls:
        if failed:
            results.append({
                "type": "tool_result",
                "tool_use_id": call.id,
                "toolset_name": call.toolset_name,
                "content": "Not executed: an earlier action in this turn failed.",
                "is_error": True,
            })
            continue
        result = browser.tool_result(call)
        failed = bool(result.get("is_error"))
        results.append(result)
    messages.append({"role": "user", "content": results})
```